Being in one Claude Team or Enterprise organization doesn't prevent a person from being in another, because simultaneous membership in several is allowed. It is also possible for more than one organization to share an email domain. In that situation, provided they are all discoverable, a new user signing up with a matching work email address is shown all of them and chooses which one to join. The feature that presents this choice during sign-up is organization discovery.